**The `page` query parameter of List Environments**

`page` is an optional string parameter of `GET /v1/environments`, the beta List Environments method in the Claude API. It takes an opaque cursor, meaning a token that is passed back exactly as received. The value comes from the `next_page` field of the previous response. Once `next_page` is `null`, no more results are available.

```bash
curl "https://api.anthropic.com/v1/environments?page=page_MjAyNS0wNS0xNFQwMDowMDowMFo=" \
    -H 'anthropic-version: 2026-10-21' \
    -H 'anthropic-beta: managed-agents-2026-04-01' \
    -H "Authorization: Bearer $ANTHROPIC_API_KEY"
```